**Q: Can I switch Claude Code artifacts off for one project only? And could a project file switch them on again?**

Off works, on doesn't. Artifacts are the live pages Claude Code publishes to claude.ai. To disable them for a project, put this in its `.claude/settings.json` or `.claude/settings.local.json`:

```json
{
  "enableArtifact": false
}
```

Artifacts are then off for sessions that load that file. The key works in one direction only in these two files: `"enableArtifact": true` in either one doesn't turn artifacts back on. Check your version too, because honoring the key in project and local settings requires Claude Code v2.1.242 or later.